After a long session, you may want to read the text of the snapshots tied to it in a Claude Managed Agents memory store (public beta). Filter by `session_id` and ask for `view="full"`, since `content` is left out by default. Results are paginated, with the latest change first. Other filters are `memory_id`, `operation`, `api_key_id`, and the time bounds `created_at_gte` / `created_at_lte`. The Python method is `memory_versions.list`:

```python
for v in client.beta.memory_stores.memory_versions.list(
    store.id, session_id=session_id, view="full"
):
    print(v.id, v.content)
```